**Decision Guide: Who Should Watch "Claude for Legal teams"?**

Anthropic lists three things that viewers of its on-demand webinar "Claude for Legal teams" will learn about Claude Cowork. Each one answers a different question, so a legal organization can match them to the people who would ask.

**If the question is "What does Cowork do with an actual legal document?"** the relevant part is the hands-on demo. It uses real legal documents and shows Claude Cowork carrying out redlining (marking up proposed edits), extraction (pulling information out of a document), comparison and drafting. A lawyer who wants to see the tasks performed would look here.

**If the question is "Which part of our process would it take on?"** the webinar addresses where Cowork fits in a legal workflow. Anthropic's answer is the first-pass review. According to the webinar page, having Cowork handle that initial review means the team's time goes to the calls that actually need a lawyer. Someone who allocates work across a legal team would find this part the most relevant.

**If the question is "What will we be asked before rollout?"** the webinar offers practical answers on security and data privacy. It also takes up the rollout questions that Anthropic expects two parties to raise: the IT team and the GC, or general counsel, the organization's chief lawyer. A person preparing to bring Claude Cowork to either of those parties would look to this part.